**Q: I'm midway through a Docker Compose restore of self-hosted Claude Managed Agents and I've changed my mind. The backup is already loaded, so am I stuck rolling back?**

Not if you haven't swapped the databases yet. The swap is the step that gives the restored database your current database's name. Before that step, the backup sits in a separate `_restored` database, and going back to the new release is still possible.

In the old Compose directory, where you've been running the restore, stop what's running:

```bash
docker compose down
```

Then switch to the new release's Compose directory and start it:

```bash
docker compose up --build -d
```